Windsor.ai for E-commerce, a plugin in the Claude marketplace, includes eight skills: `amazon-seller-central`, `ecommerce-get-started`, `ecommerce-insights`, `ecommerce-manage`, `google-merchant-center`, `klaviyo`, `shopify` and `woocommerce`. Five are named after a single platform. The other three begin with `ecommerce-` and handle setup, reporting across platforms, and confirmed changes.